`capabilities.code_execution` is a top-level value in Claude's Models API, and its name invites a mistake. It reports whether code running in the code execution tool can call the request's other tools, as in programmatic tool calling. It should not be used to check whether a model accepts the code execution tool. That check reads a different value, `capabilities.server_tools.code_execution.supported`.